**Why Claude Tag rejects a role ARN during AWS role setup**

An admin pastes an IAM role's ARN while connecting the role to Claude Tag, and the **Role ARN** field refuses it. Most often the ARN comes from AWS GovCloud (US) or AWS China, two partitions that role connections don't support. The **Connect an AWS role** dialog, opened from **Cloud roles** on the **Federated agent access** page, reports this rejection with the text "Enter a role ARN like `arn:aws:iam::123456789012:role/ClaudeTag`".